**Decision guide: when to save a script inside an Agent Skill**

An Agent Skill is a folder, built around a SKILL.md file, that gives an agent specialized instructions and resources. Skills can include scripts that act as tools. These questions draw on Anthropic's reasoning for doing so.

**Does the agent keep writing the same code?** Anthropic reported in January 2026 that it repeatedly saw Claude write one script for applying Anthropic styling to slides, so it asked Claude to save that script as a tool for itself:

```python
# anthropic/brand_styling/apply_template.py
import sys
from pptx import Presentation

if len(sys.argv) != 2:
    print("USAGE: apply_template.py <pptx>")
    sys.exit(1)

prs = Presentation(sys.argv[1])
for slide in prs.slides:
    ...
```

**Might the tool need to change?** Anthropic notes that a model can't always modify or extend a traditional tool, and that some such tools come with poorly written instructions. It describes code as modifiable and self-documenting.

**Is context space a concern?** Traditional tools often bloat the context window, according to Anthropic, while code doesn't need to be in context at all times. A skill loads in levels: its name and description take about 100 tokens at startup, the SKILL.md body takes under 5k tokens once the skill is triggered, and resources and code cost nothing until accessed. A script returns only its output.

**Where does the material belong?** The open Agent Skills specification defines three optional folders beyond SKILL.md. Executable code goes in `scripts/`, documentation for on-demand loading goes in `references/`, and templates and other resources go in `assets/`.